Claude Code Action, the GitHub action in anthropics/claude-code-action, prepares pull requests in two steps. First, Claude creates commits on a branch. Then it links back to a PR creation page on GitHub that is already prefilled. The action's documentation lists this ability as "Prepare Pull Requests" among the things Claude can do when it runs on GitHub issues and pull requests.